**Checking availability and storage before committing**

An engineer planning a travel-itinerary assistant is comparing places to host the agent. She also wants travelers' planning conversations to remain after a trip is booked, and she needs to know what is kept.

Claude Managed Agents is offered in beta on three platforms: the Claude API, Claude Platform on AWS, and Claude Models on Google Cloud (Anthropic managed). Its beta header is `managed-agents-2026-04-01`.

On storage, a Managed Agents session is a stateful resource, and its transcript persists until you delete it. Her itinerary conversations therefore stay in place unless her code removes them, and cleanup is her job. Managed Agents is not eligible for zero data retention (ZDR). The one exception is self-hosted Managed Agents under Legacy ZDR.